**Code review: summarizing settings updates from the Claude compliance feed (Python)**

The function under review describes one entry from the `updates` array of a `ClaudeOrganizationSettingsUpdated` activity, as returned by the Claude API's `GET /v1/compliance/activities` endpoint.

```python
def describe(update):
    before = "on" if update["previous_value"] else "off"
    after = "on" if update["current_value"] else "off"
    return f'{update["type"]}: {before} -> {after}'
```

**Comment 1.** Both value fields are optional and nullable. For `api_key_creation_enabled` (the setting that allows members to create new API keys) and `password_manager_integration_enabled` (the password manager integration setting), each value is an optional boolean or null. Indexing can raise `KeyError`, and null should not print as "off".

**Comment 2.** The output is wrong for `keyless_sign_in_enabled`, which governs members using the API without an API key by signing in to an app. A null `previous_value` there means the setting had not been set, so it was on.

**Comment 3.** Some values are not booleans. `claude_science_featured_connectors_enabled_list_changed` and `claude_science_featured_connectors_disabled_list_changed` carry arrays of ids for featured connectors individually turned on or off for members in the standalone Claude Science desktop app. Null or an empty list means none. A non-empty disabled list would currently print "on".

Suggested revision:

```python
CONNECTOR_LISTS = {
    "claude_science_featured_connectors_enabled_list_changed",
    "claude_science_featured_connectors_disabled_list_changed",
}

def describe(update):
    kind = update.get("type")
    before = update.get("previous_value")
    after = update.get("current_value")
    if kind in CONNECTOR_LISTS:
        return f"{kind}: {before or 'none'} -> {after or 'none'}"
    if (kind == "keyless_sign_in_enabled"
            and "previous_value" in update and before is None):
        before = "not set (on)"
    return f"{kind}: {before} -> {after}"
```